While an agent migrates a hotel booking site's database, its developer spots a mistake in the migration instructions stored in the repository. He fixes `.claude/skills/migrations/SKILL.md`, pushes the commit, and sees no change in the session that is already running.

Claude Managed Agents scans repository skills once, at session start. These are the skills in the root `.claude/skills` directory of a repository mounted on a cloud sandbox session through the `github_repository` resource. The scan uses the repository state checked out at that moment: the branch or commit in the resource's `checkout` setting, or else the default branch. Commits pushed mid-session are not picked up.

He needs to start a new session to get the updated skill. The state it checks out must contain the fix, so a `checkout` pinned to an older commit has to be changed too.